**Q: How many records can Claude get through with Rippit, and how fast?**

Rippit's listing on the Claude marketplace says that Claude can query millions of records in seconds through the plugin. The data has to reach Rippit first, and the listing names three routes: connecting business tools, uploading files, or sending data through the bulk ingest API. After that, according to the listing, Claude can also run AI analysis across every row of a dataset instead of only the handful of rows that fit in a conversation. Note that the listing attaches "in seconds" to querying records. Both the speed and the scale are Rippit's own description of its platform.